A translator's helper script sends restaurant menus to Claude with cURL and saves the result to a file. Its developer assumed the reply was one string and saved the `content` field directly. The file ended up holding square brackets and nested objects where the menu should be.

In a Claude Messages API response, `content` is an array of blocks, and each block has a `type`. To extract all of the text, a script walks the array, keeps the blocks where `type == "text"` and reads the `text` field of each. With the JSON response stored in a shell variable named `response`, the JSON tool `jq` does it in one line:

```bash
echo "$response" | jq -r '.content[] | select(.type == "text") | .text'
```

This prints every text block and skips blocks of any other type. The `-r` flag removes the JSON quotes, so the menu file receives plain text.